### Retrying a dropped remote MCP server by hand outside interactive sessions

Getting a dropped remote Model Context Protocol (MCP) server back manually depends on how Claude Code is running. For a non-interactive `claude -p` run, launch the run a second time. For an Agent SDK session, have your code reconnect the server. One step comes earlier if the server requires a new sign-in: check that it appears in the output of `claude mcp list`, and if it does, sign in from your shell with `claude mcp login <name>`.